# Built, In Development, In Pilot: Cox Communications' AI Systems by Stage

This overview sorts Cox Communications' AI work with Claude and Accenture by how far along each part was in Anthropic's June 29, 2026 case study.

**Built: the data foundation.** Cox had rebuilt its data layer as The Cube, a six-layer, AI-curated architecture. Existing classic machine learning is referenced at the bottom, along with new signals and feature stores. In the upper layers, according to Head of AI Eric Pace, Cox injects Claude models behind the scenes for insights or intelligence it could not get before.

**Built: the "ami" agents.** Cox said its marketing suite had delivered 55% faster speed to market, 40% higher efficiency, and an early indication of a 2-point conversion lift, and that the capacity gained went to new growth instead of cuts. SAMI, the suite's sales agent, had reduced a seller's call preparation from hours to minutes. The suite also assists order-fulfillment specialists in organizing and executing their work.

**In development: dictated notes.** New SAMI capabilities under development let a seller dictate notes between visits, then have the system enrich the opportunity and update Salesforce.

**In pilot: the go-to-market agent.** Cox was testing a whole-funnel agent on small business buyers who purchase one product digitally, customers who are difficult to serve with dedicated human attention. It aimed for on the order of 1,000 new customers in four to six weeks. For this agent Accenture built a "Skill Studio," in which business users record tacit knowledge as reusable skills, including how to interpret competitive data and formulate actions from it. The majority are optional, and the agent can revise them as it learns from results.

**Intended next.** Pace called the pilot "a blueprint we can apply everywhere," in service of Cox's goal of making the company 10x what it is.